**Bringing Claude into a team's channel**

A team that wants Claude to gather the week's threads and post a status draft where everyone can reply first needs Claude present in the channel. The name to add is @Claude, and the product this refers to is Claude Tag. After adding it, the team can check what Claude is able to read in that channel, then go on to schedule recurring work, called routines, such as a weekly digest.